**Ramping high volume onto Claude Sonnet 5.6**

Shifting a large volume of Claude API requests in stages is the instruction for one particular migration to Claude Sonnet 5.6. It is the move from Claude Sonnet 5.5, the starting model with the fewest changes to make. Teams on Claude Sonnet 5, 4.6, 4.5, or 4, or on Claude Haiku 5.5 or 4.5, have more Messages API steps and should follow the checklist for their own model.